A trail-running shop wants customers to upload a photo of a worn shoe and get written advice on a replacement. Claude Opus 4.5 handles that format: it accepts text and images as input and returns text.

Recommending recent shoe releases raises a question of dates, and Claude Opus 4.5 has two. Its reliable knowledge cutoff, the date through which its knowledge is most extensive and reliable, is May 2025. Its training data cutoff is later, August 2025. The developer should treat May 2025 as the line for dependable recall and put details of newer products into the request as text. Claude Opus 4.5 is also deprecated, and its recommended replacement, Claude Opus 5.6, has a reliable knowledge cutoff of October 2026.